A costume-rental house asks a freelance developer to list the expiry dates for the link between Claude and its wardrobe catalog. An Owner opens the link's admin page for her, and the section listing tokens that she expected is missing.

The missing section identifies the tunnel's generation. An existing MCP tunnel in claude.ai is a research preview tunnel if its page, under **Organization settings > Tunnels**, shows any of these signs:

* a **Beta** badge
* **Beta token**
* no **Connect tokens** section

One sign is enough. For such a tunnel, she reads the guidance on upgrading from research preview first, ahead of the Claude Enterprise MCP tunnel routine of tracking expiry dates and checking certificate renewal. A leaked credential is the exception to that order, because responding to a leak comes before anything else, even on a research preview tunnel.